# Runbook: preparing another workspace for a CMEK key

Follow this runbook on Claude Platform on AWS when a workspace is about to be put under a customer-managed encryption key (CMEK) held in AWS KMS and the key policy limits use by compartment ID.

**Step 1. Pick an eligible workspace.** It must have no key attached, and it cannot be the Default Workspace. Prefer a newly created workspace, since whatever data a workspace already holds remains under Anthropic's key.

**Step 2. Get its compartment ID.** Either call the Get Workspace endpoint and read `compartment_id`, or open the Data retention page in the Claude Console, select the workspace from the dropdown menu at the top, and copy **Compartment ID** under **Encryption key**.

**Step 3. Update the crypto statement.** Add the new value to the `StringEquals` list without removing any workspace that the key already serves:

```json
"StringEquals": {
  "kms:EncryptionContext:anthropic:compartment_uuid": [
    "<EXISTING_COMPARTMENT_UUID>",
    "<NEW_COMPARTMENT_UUID>"
  ]
}
```

This list decides which workspaces can encrypt and decrypt with the key. If you would rather let every workspace in the AWS account use it, delete the whole `StringEquals` entry and leave the `ArnLike` entry for `aws:SourceArn` in place.

**Step 4. Confirm that you can attach.** The IAM principal you sign in with needs one of `aws-external-anthropic:UpdateWorkspace` and `aws-external-anthropic:CreateWorkspace`. It also needs `kms:DescribeKey`, `kms:Encrypt`, and `kms:Decrypt` on the key. To select the key from a list, which is optional, add `kms:ListKeys` alongside `kms:DescribeKey`.